After interrupting a Claude Managed Agents (beta) session with `user.interrupt`, a client may want to drop tool calls that its workflow run threads still have waiting. Every one of them must get a response, and the form depends on the call. If it is asking for confirmation, deny it. If it is a custom tool call that was allowed, return a result whose `content` explains the reason in text and whose `is_error` is `true`.